One morning a data engineer notices that the follow-up suggestions he used to see above his input box have gone missing. He installed the feature months ago from a community marketplace on GitHub and wonders whether something changed there.

The place to check is the anthropics/claude-plugins-community repository, which holds the next-steps plugin. Its README carries a warning: "This repository is deprecated." According to that warning, the repository will be archived and then deleted, and plugins installed from this marketplace may stop loading. The README directs users to find plugins at claude.ai/plugins instead, and asks them to install their plugins again from there.

For the engineer, the deprecation is one possible cause, since the warning says plugins "may" stop loading. The step the README gives is to go to claude.ai/plugins and reinstall from that site.